**Decision guide: showing Canva designs to the owner in the canva-creator skill**

The canva-creator skill in Anthropic's small-business plugin has rules for displaying finished Canva designs. Its gotchas file warns of gray "Show Image" boxes, the broken placeholders that appear where a picture should render.

*Which URL can be used?* Canva's autofill response (autofill is the call that fills a template to create a design) returns authenticated CDN thumbnail URLs from `design.canva.ai`. They are short-lived and expire within minutes, so markdown like this is broken by the time the message appears:

```
![Hero 1](https://design.canva.ai/xxx)
```

The skill tells Claude never to re-embed these URLs. It may let the native Cowork carousel render the tool result automatically, or export each design with `POST /exports` and embed the permanent export URL. The final fallback is a link to the permanent edit URL, `https://www.canva.com/d/{design_id}`.

*One block per design, or one group?* One group. Designs listed as separate image blocks render as broken gray placeholders, while a single grouped response triggers Cowork's side-by-side carousel, which renders correctly. One prompt goes below it:

```
Here are 4 hero designs for Week 1. Scroll through the carousel
above and let me know which one to keep.
```

*Can a carousel go out with one design broken?* No. A job error, an expired preview URL or a rendered placeholder can spoil one design in a batch. An owner who sees three real designs beside one gray rectangle loses trust in the remaining three, even though nothing is wrong with them.